An executive assistant signs in to Google from Claude Desktop without any trouble, yet every request Claude makes to her Drive and Calendar is refused. Viktor, the administrator, is puzzled, since he reused the OAuth client he created months ago for BigQuery. The firm runs Claude Desktop on third-party inference.

One setting on the client produces this symptom when it's missing. Google's Workspace MCP servers (Gmail, Drive, Calendar, Docs, Sheets, Slides, and Chat) require the OAuth client to have **Use this client for an AI-powered agent** selected. Without it, they refuse Claude's requests even after the user has signed in, so a successful sign-in doesn't show that the option is on.

Viktor opens the Google Cloud console, goes to **Google Auth Platform > Clients**, and selects that option on the client. The check applies to clients created earlier, like his, as well as to new ones.